**Does approved status mean EFS is ready to configure?**

*We're already an approved company, so I figured we could go straight to configuring Enterprise Frontier Safeguards for customers on Claude Platform on AWS. Correct?*

Only one step drops away. Being approved means you don't have to request access to Enterprise Frontier Safeguards (EFS) on Claude Platform on AWS or on Claude Models on Google Cloud (Anthropic managed). Two things still come before configuration. First, an admin accepts the terms in the Verification Portal, reached from the Claude Console's Grants or Programs page. Second, you ask your Anthropic account team for the remaining setup steps and hold off on them until the team confirms that your organization can offer EFS to your customers.